**Checks (self-hosted Agent Proxy, Claude Code)**

A check is a description of a request that Claude Code's self-hosted Agent Proxy sends to Anthropic. The order matters: the proxy sends the check first and forwards the session's request afterward. Checks don't always map one to one onto requests, because a single check can cover a session's connections to the Anthropic API.